A game studio has an in-house coding agent that fixes bugs in its level editor overnight, running at `max` effort. After moving the agent from Claude Fable 5.1 to Claude Fable 5.2, the lead engineer sees a higher bill. The logs show the agent launching helpers that reread the patch it has just written.

Those helpers are subagents, additional agents that the main one starts for part of the job. In an agentic coding product at higher effort levels, such as `xhigh` and `max`, Anthropic observed Claude Fable 5.2 using subagents to review its own work. On the same tasks, Claude Fable 5.1 didn't do so.

The difference matters for budgeting, because subagents can account for a large part of what a session costs. The studio should set expectations for subagents, re-run its effort sweep on its own evals, and take a new cost and latency baseline on `claude-fable-5-2`.